A podcast production team wants its show-notes agent to look up guest spellings and recurring segment names, and to add new ones as episodes ship. One engineer has sketched a custom database with special read and write functions for the agent to call.

Claude Managed Agents offers memory stores (beta) for this job. A memory store is a workspace-scoped collection of text documents optimized for Claude. Once attached to a session, it appears as a mounted directory in the session's sandbox, and the agent opens and edits it with the file tools that it uses on the rest of the filesystem.

Those file interactions require the agent toolset, so the engineer enables it when creating the agent. Amazon Bedrock works differently: there the agent uses memory tools that the service runs instead of a mounted directory. On self-hosted sandboxes the directory is a synced copy rather than a live mount.